Volunteers' shifts and pantry inventory at a food bank live on two MCP servers, and each offers a tool named `update`. The developer's Rust rule is meant to let shift changes through and send inventory changes to a coordinator, yet it receives only the word `update`.

The missing piece is already on the event. In Claude Managed Agents (beta), `AgentMcpToolUse` has an `mcp_server_name` field next to `name` and `input`. Join the server and the tool into one string and give that to the approval check:

```rust
// Event is BetaManagedAgentsStreamSessionEvents,
// Permission is BetaManagedAgentsAgentEvaluatedPermission
Event::AgentMcpToolUse(call) if call.evaluated_permission == Some(Permission::Ask) => {
    let name = format!("{}/{}", call.mcp_server_name, call.name);
    confirm(&call.id, approve(&name, &call.input)).await?;
}
```

`approve` is your function, taking the name and the input as a `serde_json::Value`. `confirm` is your helper that sends `user_tool_confirmation`. When no coordinator is watching, deny the call instead of allowing everything.